# Troubleshooting: `MissingMethodException` when reading `StopDetails` in the Anthropic C# SDK

**Symptom.** An application moves to version 13.25.0 of the Anthropic C# SDK, and a library that it depends on throws `MissingMethodException` at the point where it reads `StopDetails` on a beta message.

**Cause.** Version 13.25.0, released on 2026-12-22, changed `StopDetails` on beta messages to return `BetaStopDetails`. That type is a union, which means that one value can hold any of several kinds of stop detail, and a refusal is only one of them. A library that was built against an earlier version and reads this property fails until it is rebuilt.

**Fix.** Rebuild each library that reads `StopDetails` on a beta message, and make the code check the union's type before it touches a refusal's fields. This expression yields the refusal's category, or `null` when the details are missing or are not a refusal:

```csharp
message.StopDetails?.TryPickRefusal(out var refusal) == true ? refusal.Category : null
```

**Related changes to check during the upgrade.** The same release introduced resumption and server timeouts. A caller that sends the `resumption-2026-10-08` beta and enables `resumption` can continue a response that stopped at a limit, and `server_timeout_minutes` sets how long the server works on a request. Version 13.25.0 also shipped the `BetaAutoResumeHandler` helper for resuming turns that stop early, and it let threads resume a turn from its token.

**If the category is wanted for tracing.** The client began putting the refusal category on its OpenTelemetry spans in version 13.21.0 (2026-12-14), so a team that collects those spans can look for it there as well.